Sending bot messages to `https://api.zoom.us/v2/im/chat/messages` requires a Bearer token, and no user has to interact to produce it. A POST to Zoom's token endpoint, carrying the base64-encoded client ID and secret as Basic credentials, returns the `access_token`:

```javascript
// Step 1: Get bot token (no user interaction)
const credentials = Buffer.from(`${CLIENT_ID}:${CLIENT_SECRET}`).toString('base64');
const response = await fetch('https://zoom.us/oauth/token', {
  method: 'POST',
  headers: { 'Authorization': `Basic ${credentials}` },
  body: 'grant_type=client_credentials'
});

const { access_token } = await response.json();

// Step 2: Use access token to send bot messages
fetch('https://api.zoom.us/v2/im/chat/messages', {
  headers: { 'Authorization': `Bearer ${access_token}` }
});
```

The Zoom Plugin's API Selection Guide gives this client_credentials flow for the Zoom Chatbot API.